**formio-application**

formio-application is the default "build me an app" orchestrator in the Form.io plugin for Claude. It does two jobs. Given an idea described in plain language, it builds a new application backed by a Form.io project. Given an app that already exists, it extends that app with a new feature. It is one of the skills that the plugin bundles with the Form.io MCP server.